# Questions about the comment controls in Claude's artifact panel

**Where is the comment button, and how do I reach it by keyboard?**
For a Claude Slides deck or a Claude Design design, "Comment" is an icon in the header of the artifact panel, the area beside the conversation where the artifact opens. If focus is inside the artifact, press Escape until it reaches the panel, then press Tab until you arrive at the button.

**Can I tell whether there is feedback waiting?**
Yes. When the deck or design has open comments, the button's label includes their number, such as "3 open comments."

**How do I see all comments together?**
Next to "Comment" is a second button, "More comment options." Open it and choose "Show all comments" to get a single list. Pressing Return (Enter on Windows) on a row takes you to that comment.

**Does the button do the same thing in Claude Docs?**
No. In decks and designs it turns on comment mode, where the next thing you choose gets a comment. Docs have no comment mode: the header's comment button shows or hides the list of all comments, and you add a comment with the doc's own shortcut.

**Does Claude act on my comment?**
In a deck or a design, that is set by the "Send to Claude" checkbox before the send button, which controls whether the comment also goes to Claude as a request. Adding comments isn't possible with view-only access.

**Which plans include these editors?**
Free, Pro, Max, Ultra, Team, and Enterprise. On Enterprise plans they turn on by default on October 15, 2026, and owners can turn them on earlier.